The email comparison rules of Sign in with Claude (beta) decide whether an address in your database really matches the ID token's `email` claim. There are two:

1. Lowercase only the letters A to Z in both addresses, without a built-in case function, which might alter other letters too.
2. Require the full addresses to be identical, keeping dots and anything after a `+`.

An authentication library may link accounts by email address only if it follows these rules and every other rule of the account-linking step. Otherwise, don't let it link them.